Scheduled tasks in Claude Cowork run at a time the user sets, and there are two ways to create one. The user can ask Claude to set up a scheduled task, or open **Scheduled** in the sidebar and add a new one. One condition applies when the task uses a folder on the user's computer: the machine has to remain on and awake, with the Claude desktop app open, so that Claude can access the folder.